# On-call runbook: the nightly plugin publish job is red

**Scope.** This job adds versions to organization-owned plugins in our Claude Enterprise organization through the Plugins API endpoint `POST /v1/organizations/plugins/{plugin_id}/versions`. A version is a stored snapshot of a plugin's files.

**First, open the job log.** The job prints the plugin's `latest_version_id` before it uploads. Copy that value, because it is needed to find out whether a failed upload was stored. Then match the response to one of the cases below.

**`409` with no `error_code`.** A different upload to the same plugin, or a change of its served version, has not finished. A plugin handles one of these operations at a time. Wait briefly and rerun the job.

**`409 skill_name_taken`.** The plugin is in the library marketplace, and this build adds a skill whose name an organization skill already has. Sending the same archive again leaves the clash in place. Ask the plugin's maintainer to rename the skill, or have the organization skill removed in claude.ai.

**`503 registration_pending`.** The version exists. It was stored, and its registration did not complete. Handle it as a stored version with unfinished registration, not as a lost upload.

**Any other `5xx`.** The response does not settle whether the version was stored. It might have been. Use the `latest_version_id` from the log to establish what happened.

**After a successful rerun.** A success response shows that the version was stored, which is not the same as members receiving it. Fetch the plugin with `GET /v1/organizations/plugins/{plugin_id}` and compare `served_version_id` with the `id` that the upload returned. Matching values mean that the new build is the served version.